Staff at a Montréal bike-share operator ask for an account helper that answers in French only, even though many riders type their questions in English. The developer works in Python and wants the smallest call that does this.

The Claude Messages API takes a system prompt, an instruction that stays in force across the conversation's turns. Naming French there is more reliable than letting Claude infer the language from the rider's message. With the Anthropic Python SDK and Claude Opus 5.6:

```python
import anthropic

client = anthropic.Anthropic()

message = client.messages.create(
    model="claude-opus-5-6",
    max_tokens=1024,
    system="Always respond in French, regardless of the language the user writes in.",
    messages=[{"role": "user", "content": "How do I reset my password?"}],
)

print(message.content)
```

The user's question is in English, while `system` directs the reply into French. The final line prints the response content.